Mid-conversation system messages, the `role: "system"` entries inside `messages` in the Claude Messages API, follow a two-part precedence order when system instructions conflict. Between two such messages, the later one wins. Between one of them and the top-level `system` field, the mid-conversation message wins for the turns that come after it. The feature is available on supporting models such as Claude Opus 5.6.